Yuki is tidying the notes behind a recipe-planning agent and wants to move one from `/notes/todo.md` to a new location. She also wants the move to happen only if nobody has edited the note since she read it. Her doubt is whether the safety check looks at the note she is moving or at the place it is going.

It looks at the note she is moving. In the beta Memories API for Claude Managed Agents, a `BetaManagedAgentsPrecondition` is an optional condition on an update, and it asserts the current state of the memory being updated. When the update changes `path`, the precondition still refers to that memory's current content, not to the destination path.

Yuki therefore supplies the `content_sha256` hash of the memory as it stands at `/notes/todo.md`, and sends the new `path` in the same update.